# Design note: a run record for each Bedrock agent session

**Context.** Our claims tool starts one Managed Agents (beta) session on Amazon Bedrock per claim. We want a small record of what each session was given and what it consumed.

**Request template.** Each Create Session body has five parts: the agent ID, the sandbox ARN, the IAM role, a first user message and a title.

```json
{
  "agent": "agent_011CZkYpogX7uDKUyvBTophP",
  "environment_id": "arn:aws:bedrock-agentcore:us-east-1:111122223333:runtime/example-sandbox-a1b2c3d4e5",
  "execution_identity": {"role_arn": "arn:aws:iam::111122223333:role/ExampleRole", "type": "aws_role"},
  "initial_events": [
    {"type": "user.message", "content": [{"type": "text", "text": "Summarize claim 2291."}]}
  ],
  "title": "Claim 2291"
}
```

Some jobs also add `resources`, and the record reads those back from the session object.

**Copied files.** An `s3_object` resource is a single S3 object copied into the sandbox, in contrast to `s3_mount`, which mounts a folder. We store its `id`, its `s3_uri` (returned with `{session_id}` filled in), its `region`, and its `mount_path`, the full path of the copy.

**Files already present.** A `sandbox_path` resource describes a folder or file that the sandbox holds already. Its location field is `path`, an absolute path, so the recorder branches on `type` instead of assuming `mount_path`. We also keep `is_output`. The path is not checked to exist, so a recorded entry does not prove that the file was there.

**Shared columns.** Both types return `description`, `instructions`, `created_at` and `updated_at`. The first two are null if unset, so those columns are nullable.

**Consumption.** Timing comes from `stats` (`active_seconds`, `duration_seconds`). From `usage` we take `input_tokens`, `output_tokens`, `cache_read_input_tokens`, the `ephemeral_1h_input_tokens` and `ephemeral_5m_input_tokens` counts under `cache_creation`, the `amount` and `currency` under `list_cost`, and the `web_fetch_requests` and `web_search_requests` counts under `server_tool_use`. Since `usage` is cumulative, a later reading replaces the earlier one rather than being added to it.